A partner reviewing a stack of contract summaries wants two things: a familiar layout that allows side-by-side comparison, and a way to check each legal point. The first comes from structured summaries that keep to a format fixed in advance. The second comes from a prompt that requests an accurate citation for every legal point referenced. Claude can deliver both, which makes it suitable for standardized, verifiable legal summarization.